Who checks the sample size in an AI-assisted protocol draft? A biostatistician should, while clinical, regulatory and legal reviewers examine the document itself. This applies to protocols that Claude drafts with the Clinical Trial Protocol skill, including drafts written after the user confirmed the endpoint and sample size assumptions. Such a draft does not amount to medical, legal or regulatory advice.